**Spend cap metering and negotiated discounts**

A Linked billing spend cap (Claude Platform, beta) measures an app's monthly usage for a customer by totaling token costs and web search fees. It prices both at list rates and ignores any discount that the customer negotiated. The figure tracked against the cap and the figure on the bill can consequently differ, and a discounted customer can run into the cap while owing less than the capped amount.